About 1,600 words of core concepts and workflows, roughly 6,000 words of detailed field references and patterns, and around 8,000 words of complete working examples: these are the three layers (SKILL.md, references and examples) of a Claude Code skill built to manage context. References and examples load only when the task calls for them. The approach is called progressive disclosure, and the skill is plugin-dev's plugin-structure.